Skiers message a resort's bot to ask which lifts are open. The bot has a lift-status tool and web search tools, and its developer turned thinking off with `thinking: {type: "disabled"}`. Too often, Claude Sonnet 5 gives general advice without checking either.

With thinking disabled, Claude Sonnet 5 is less likely to reach for tools or consider searching. An application that relies on tool calls in that mode needs an explicit nudge in the system prompt. Whether thinking is on or off, a prompt can also increase tool use by spelling out when and how to use the tools properly. For unused web search tools, it should describe clearly why and how to search:

```text
Lift status changes hourly, so call the lift-status tool before answering
any question about it. Road conditions change daily, so search the web
with the road name and today's date.
```